**A header was sent, yet session usage isn't tied to the customer**

One kind of Claude Platform traffic stays unattributed even when your code supplies a customer's `uprof_` user profile ID. Messages, token counting and Message Batches requests accept the ID in the `anthropic-user-profile-id` header, but Claude Managed Agents sessions ignore that header. Adding it to session traffic therefore doesn't link the usage to an end customer. A team that runs customer workloads on Claude Managed Agents should raise this with its account team.